Developers looking for production architecture in a Zoom Team Chat app, or facing complex state management, or wanting a complete create-read-update-delete (CRUD) application to study, are all sent to the same place by the Zoom plugin for Claude. Its selection guide names Zoom's task-manager-sample, a Node.js project that the plugin rates Advanced, hosted at https://github.com/zoom/task-manager-sample.